**I've got a Ruby project with ERB templates and a bunch of rake files. I assumed the ruby-lsp plugin for Claude Code only handles plain `.rb` files, so those would be left out. Is that right?**

No, `.rb` is only one of five extensions it supports. The README of the ruby-lsp plugin, a Ruby language server for Claude Code in Anthropic's claude-plugins-official repository, gives this list:

- `.rb`
- `.rake`
- `.gemspec`
- `.ru`
- `.erb`

Your `.erb` templates and `.rake` files are both on the list, along with `.gemspec` and `.ru` files. For anything else in your project, compare its extension against those five, since they are the only ones the plugin's README names.